**What does "unknown" mean for a vault credential check?**

*So I ran the beta `mcp_oauth_validate` call on the Claude API against an MCP OAuth credential in my vault, and the status says `"unknown"`. The odd part is that the refresh shows `"succeeded"`. Is the credential good or not?*

The probe couldn't tell, and that is exactly what `"unknown"` reports. Your case matches one of the typical causes: a refresh succeeded, but the new access token wasn't tested against the MCP server. A network error is another example that produces the same verdict. To find out whether the credential works, validate it again by repeating `POST /v1/vaults/{vault_id}/credentials/{credential_id}/mcp_oauth_validate` and reading the top-level `status` in the new response.